A vending-machine restocking service is porting its administration job from a curl script to Python. The developer has begun copying over the part that swaps the job's identity token for an access token.

That part can be dropped. Under Workload Identity Federation (WIF) on Claude Platform, the client determines who does the token exchange. A curl workload does it itself: it trades its JWT for a short-lived `org:admin` bearer token through the same exchange as any other federated workload, then sends it in the `authorization: Bearer` header to the Admin API.

The Anthropic SDK and the `ant` CLI handle it for the workload. They exchange the identity token on the first request, then reread it and repeat the exchange before the access token expires. With the federation environment variables set, and `ANTHROPIC_API_KEY` and `ANTHROPIC_AUTH_TOKEN` unset, the Python SDK code is:

```python
client = anthropic.Anthropic()

service_accounts = client.organization.service_accounts.list()
```